**`AnthropicBedrockClient` in C#**

`AnthropicBedrockClient`, in the `Anthropic.Bedrock` namespace, calls Claude on Amazon Bedrock (`bedrock-runtime`) from C#. Its constructor takes the result of `await AnthropicBedrockCredentialsHelper.FromEnv()`. That result can be null, so it is guarded with `?? throw`. The default credentials read the region from `AWS_REGION`. Claude Opus 4.6, shown with the `us.` regional prefix (CRIS), needs an SDK version from before API version `2026-10-21`.

```csharp
using Anthropic.Bedrock;
using Anthropic.Models.Messages;

AnthropicBedrockClient client = new(
    await AnthropicBedrockCredentialsHelper.FromEnv()
    ?? throw new InvalidOperationException("AWS credentials not configured.")
);

var response = await client.Messages.Create(new MessageCreateParams
{
    Model = "us.anthropic.claude-opus-4-6-v1",
    MaxTokens = 256,
    Messages = [new() { Role = Role.User, Content = "Hello, world" }],
});
```